**Custom sandbox image, no errors, no code checked out**

*I built my own sandbox image for self-hosted Claude Managed Agents and it just launches the worker. I figured cloning happened elsewhere. The repositories never show up.*

Cloning depends on your image. The script `cma-with-repositories` clones the session's repositories, and a custom sandbox image has to run it before the worker, the process that runs tools such as `bash`. An image that starts only the worker skips that step.

First, though, confirm that the session has no `session.error` event. A clone that was attempted and failed produces that event, and the fix is whatever cause it names. With no such event, check that the script runs and that it comes ahead of the worker.